"Reliable knowledge cutoff" is a model specification that gives the date through which a Claude model's knowledge is most extensive and reliable. It is listed separately from the training data cutoff. For Claude Opus 4.7, a legacy model released April 16, 2026, the two entries hold one value: the reliable knowledge cutoff is January 2026, and the training data cutoff is January 2026 as well.